**My Claude agent loop dies on the second request with a 400**

*The first call works, Claude asks for a tool, I run it. Then the follow-up gets `invalid_request_error`, something about `redacted_thinking`. Is my tool output malformed?*

Read the message text before suspecting the tool output. If it contains `` `thinking` or `redacted_thinking` blocks in the latest assistant message cannot be modified ``, the Claude API is objecting to the assistant message that you sent back, not to your result. Somewhere between receiving Claude's response and continuing the conversation, your application is altering the thinking blocks in that message. Look at whatever code handles the response before it rejoins the history. Return the whole assistant message unchanged, append your `tool_result` (the block carrying the tool's output), and the cause is gone.